Tomás has a working Python agent for a library catalogue, with a `tools` list of read-only lookups. He wants to try a version in which Claude's own scripts make the lookups, while leaving the original list untouched for comparison.

Programmatic Tool Calling (PTC) in the Claude API lets Claude write code that calls tools in the code execution environment. The Claude Cookbook tutorial of November 24, 2025 prepares tools in three steps: copy the list, set `allowed_callers` on each tool, and append the code execution tool.

```python
import copy

ptc_tools = copy.deepcopy(tools)
for tool in ptc_tools:
    tool["allowed_callers"] = ["code_execution_20250825"]

ptc_tools.append(
    {
        "type": "code_execution_20250825",
        "name": "code_execution",
    }
)
```

This loop opts in every tool, which is appropriate only when all of them are safe for programmatic or repeated execution. Tomás then passes `ptc_tools` to the beta messages API with `"advanced-tool-use-2025-11-20"` in `betas`.